**I'm defining a type for Activity Feed events. Should `transparency_log_leaf_index` be a required integer, a nullable one, or optional?**

Make it optional. On `GET /v1/compliance/activities`, only two activity types carry `transparency_log_leaf_index`: `anthropic_access` and `cmek_preserve`, the Access Transparency events. They carry it as an integer whenever the event has a leaf, meaning an entry in your organization's transparency log (beta). Other activity types never include it.

For an event with no leaf, the Compliance API leaves the key out rather than sending `null`. A robust verifier still treats an absent key and a `null` value the same way, so route both to the same branch in your code.